**The precondition for `system_message_supported: true`**

`system_message_supported: true`, in a model's `models.settings` entry on a self-hosted Claude Managed Agents server, lets sessions on that model accept `system.message` events. Set it only after confirming that the inference provider accepts a message with the `system` role on this model. Should the provider refuse that message, each later turn of a session that received the event fails, and the failures continue even after the field is set to `false`.